**Q: Our support agent (Claude Agent SDK, TypeScript) has a long, fixed set of triage instructions, and I glue a few lines about the current ticket onto the end. I assumed the fixed part would be cached since it never changes. Why does it keep missing?**

Because both parts travel as one string. Changing the ticket details changes the whole system prompt, so the unchanged instructions miss the prompt cache too. This mix of identical instructions and per-request context, such as the customer or ticket, is what `SYSTEM_PROMPT_DYNAMIC_BOUNDARY` is for. Pass an array with the marker between the two parts:

```typescript
systemPrompt: [instructions, SYSTEM_PROMPT_DYNAMIC_BOUNDARY, ticketContext]
```

The Python SDK has no array form. Splitting needs Claude Code v2.1.334 or later outside the Claude API and Claude Platform on AWS, or when pre-release capabilities are off.